`READ_MAX_BYTES` and `BetaBase64PDFBlockParam` are exports that were renamed or removed in version 1.x of the `anthropic` Python SDK. Four more names are in the same group, and for these the import location matters: `ProxiesTypes` and `Transport` when imported from `anthropic`, and `AsyncTransport` and `ProxiesDict` when imported from `anthropic._types`. A project upgrading from 0.x searches for all six.